A language-learning app's tutor agent notes each student's weak verbs in a memory store. The backend deletes the session the moment a lesson ends, and now and then the newest notes never appear in the store.

In self-hosted Claude Managed Agents, deleting a session loses any changes to memory stores that its sandbox hasn't saved yet. An immediate delete can catch the last notes in that unsaved state. The fix is a change of order: archive the session first, which gives the sandbox time to save the changes, and delete it afterward.

Unsaved memory store changes can be lost in a second way. On Kubernetes and Docker Compose, a sandbox stops after about 1 hour, even mid-turn, and the turn continues in a new sandbox without those changes. A long task such as grading a term's worth of essays in one turn is exposed to that loss.